Before new accounting rules are designed for a crypto organization on Tres Finance, it helps to see where transactions land under the rules already in place and which ones are left uncovered. Claude can offer that view with the prompt "Would you like me to export a presync report?", letting the user pick a date range (start/end) or all-time. The export runs only if the user agrees. This offer is Step 1.5, an optional but recommended step that follows data fetching in the TRES Finance plugin's `tres-erp-rule-suggestions` skill.